Symmetric, used for encrypting and decrypting, built on key material that originates in KMS, and confined to a single Region: that is the kind of AWS KMS key Claude Platform and Claude Enterprise need for customer-managed encryption keys (CMEK). Key material origin and Regionality sit under **Advanced options**, and an alias such as `anthropic-cmek` is entered afterward. All of these choices are made in the AWS KMS console after going to **Customer managed keys** and clicking **Create key**.